**Q: We're dividing up workstreams and I got handed both people and environmental. What does the dd-checklist skill put in each?**

In `dd-checklist`, the due diligence skill in the private-equity plugin of Anthropic's anthropics/financial-services repository, HR / People Due Diligence has six items: org chart and headcount trends, compensation benchmarking, benefits and pension obligations, key employee retention risk, culture assessment, and union/labor agreements.

Environmental / ESG (environmental, social and governance) is shorter, with three items: environmental liabilities, regulatory compliance history, and ESG risks and opportunities. The skill marks this workstream "where applicable", so it depends on the deal, while the HR / People workstream has no such condition.